**Do I have to tag @Claude on every follow-up while it's working?**

No. With Claude Tag in Slack, you steer a task in progress by replying in the same thread, and once Claude is working in that thread, another @-mention isn't needed. A plain reply such as this one is enough:

```text
Status check — what's done and what's left?
```

The same goes for a change of direction or a request to post a draft. What matters is where you reply: your message has to go in the thread where the task is running, because a reply there goes into the session doing the work.